**MacOS-MCP**

MacOS-MCP is a plugin listed in the Claude marketplace on claude.com, where its tagline reads "Lightweight MCP Server for macOS desktop interaction". It is an open-source MCP (Model Context Protocol) server, and its role is to bridge AI agents with the macOS operating system. Through that bridge, an agent driven by a language model can act on a Mac's desktop. The listing carries an "Add to Claude" button.